Claude model IDs for Amazon Bedrock include region-specific prefixes. An example is `us.anthropic.claude-sonnet-4-6`. When Claude Code GitLab CI/CD, the beta integration that runs Claude Code in GitLab pipeline jobs, uses Amazon Bedrock as its provider, the desired model is passed through the job configuration or the prompt, if the workflow supports it.